Ines maintains a question bot for a camera retailer. It pastes bare paragraphs into the prompt with no titles or overviews, and she wants the model to see what each passage is about.

Summary-indexed retrieval, Level 2 of the Claude Cookbook guide to retrieval augmented generation (RAG, published July 2, 2024), fits this need. RAG means fetching relevant documents and handing them to the model with the question. Beforehand, Claude writes a short summary of every chunk. At question time the process has three steps:

1. Search the vector database with the query's embedding and retrieve the top k most similar documents.
2. For each document, put the chunk heading, the summary and the full text into the context given to the LLM.
3. Generate the answer from that enriched context.

The guide's Python example uses `k=3` and describes better answers as a potential gain, which its evaluation suite then measures.